A food-delivery company runs dozens of services that all hold Idira identities, yet only the menu translator should be able to call Claude.

A federation rule in Workload Identity Federation narrows access. For one Idira Secure Workload Access (SWA) workload, set `subject_prefix` to its full SPIFFE ID and `audience` to `https://api.anthropic.com`:

```json
{
  "name": "swa-prod-my-service-account",
  "issuer_id": "fdis_...",
  "match": {
    "subject_prefix": "spiffe://prod.example.com/k8s-nodegroup/ns/my-namespace/sa/my-service-account",
    "audience": "https://api.anthropic.com"
  },
  "target": {
    "type": "service_account",
    "service_account_id": "svac_..."
  },
  "workspace_id": "wrkspc_...",
  "oauth_scope": "workspace:developer",
  "token_lifetime_seconds": 600
}
```

Despite the field's name, the whole ID goes in `subject_prefix` when only one workload should match. The `issuer_id` points to the registered SWA issuer, and `target` names the Anthropic service account that the translator acts as. This example uses the scope `workspace:developer` and a 600-second token lifetime. Enter these values in the Claude Console wizard or send them to the Admin API.